A support technician reads a log from a Windows video app, and it shows only "returned 8" next to a button press. She wants to turn the number into a name.

The app uses the Zoom Video SDK for Windows, whose calls return the enum `ZoomVideoSDKErrors`. Its general codes, each prefixed `ZoomVideoSDKErrors_`, are these:

| Code | Name |
|---|---|
| 0 | Success |
| 1 | Wrong_Usage |
| 2 | Internal_Error |
| 3 | Uninitialize |
| 4 | Memory_Error |
| 5 | Load_Module_Error |
| 6 | UnLoad_Module_Error |
| 7 | Invalid_Parameter |
| 8 | Call_Too_Frequently |
| 9 | No_Impl |
| 10 | Dont_Support_Feature |
| 100 | Unknown |

Her 8 is `ZoomVideoSDKErrors_Call_Too_Frequently`. A zero would have meant success, and the general list jumps from 10 straight to 100. The full enum is in the Windows API reference of the partner-built Zoom plugin in anthropics/knowledge-work-plugins.